Has a given release of the Claude API's Python SDK been published yet? PyPI can answer in either of two ways. One is to download the package's JSON and read the keys of its `releases` entry:

```bash
curl -s https://pypi.org/pypi/anthropic/json
```

The other is to let pip query the versions of the `anthropic` package:

```bash
pip index versions anthropic
```